**Q: Our security team already tracks new attacks on AI agents and patches them as they appear. Isn't that enough?**

Anthropic's guide "Zero Trust for AI Agents" argues that it is not. In the guide's view, an organization that only identifies and mitigates current threats stays reactive and is always chasing the next exploit, because each fix answers an attack that is already known. The guide says that building agentic solutions on Zero Trust principles puts an organization on firmer ground. It lays those principles out as implementation guidance in three capability tiers, named Foundation, Enterprise and Advanced, and it treats agent identity and authentication as the foundation for every other security capability.